Marisa builds booking software for a small chain of veterinary clinics, and her manager has asked her to add an AI feature. She would like to begin from example code and adjust it to her app, since writing everything from a blank file would take longer. The Claude Cookbooks, published by Anthropic in the GitHub repository anthropics/claude-cookbooks, are made for developers in her position. They provide code and guides designed to help developers build with Claude. The snippets are copy-able, and the README describes them as code "that you can easily integrate into your own projects." Marisa can open the repository's table of recipes, pick a guide close to her task, copy the relevant snippet and fit it into the clinic software.